**Finding out why fast mode is blocked in an Agent SDK session**

When fast mode is blocked in a TypeScript Agent SDK session, the init message (`type: "system"`, `subtype: "init"`, typed as `SDKSystemMessage`) can tell the application which check stopped it. On Claude Code v2.1.219 or later, that check is named in `fast_mode_disabled_reason`. For the session's fast mode state itself, read the separate field `fast_mode_state`. Both fields are optional in the type.

```typescript
import { query } from "@anthropic-ai/claude-agent-sdk";

for await (const message of query({ prompt: "Hello" })) {
  if (message.type === "system" && message.subtype === "init") {
    console.log(message.fast_mode_state, message.fast_mode_disabled_reason);
  }
}
```